`adata.var['mt']` is the column that the scvi-tools skill in Anthropic's Bio-Research plugin uses to flag mitochondrial genes in an AnnData object. Its data preparation reference sets the flag for gene names starting with `MT-` (human) or with `mt-` or `Mt-` (mouse), and then passes it to scanpy's QC metric function to calculate the mitochondrial percentage.

```python
adata.var['mt'] = (
    adata.var_names.str.startswith('MT-') |
    adata.var_names.str.startswith('mt-') |
    adata.var_names.str.startswith('Mt-')
)
sc.pp.calculate_qc_metrics(adata, qc_vars=['mt'], inplace=True)
```